A developer stuck on a Zoom SDK problem has two places to ask for help: a post on the developer forum, https://devforum.zoom.us/, or a ticket opened with developer support, https://devsupport.zoom.us/. These are the two help channels listed by the SDK logs and troubleshooting reference that ships with the Zoom plugin, a partner-built Claude plugin for planning, building, and debugging Zoom integrations, found in the anthropics/knowledge-work-plugins repository on GitHub.